Members of a Claude Enterprise organization each have to do their own OAuth sign-in to an MCP server that is reached through an MCP tunnel. They are not connected automatically. The reason is a limit of tunnels: they don't support auto-connect with Enterprise Managed Auth, which leaves signing in as a step for every member.